**When the SDK and a raw HTTP script return different shapes**

Dmitri runs a Ruby document service on `client.beta.files` and debugs it with an old raw HTTP script. After upgrading the Anthropic Ruby SDK, he sees that the two return differently shaped responses.

The mismatch comes from version 1.67.0 (2026-08-27). From that release, the beta Files and Skills resources, `client.beta.files` and `client.beta.skills`, stopped sending the `files-api-2025-04-14` and `skills-2025-10-02` headers. They return the same shapes as the generally available `client.files` and `client.skills`, with `Beta`-prefixed model class names under `Anthropic::Beta`.

Raw HTTP requests that still send those dated headers keep receiving the older beta shapes. Dmitri's script still sends `files-api-2025-04-14`, which explains the difference. He should update the Ruby code to expect the generally available shapes and stop treating the script's output as a reference while it carries that header.